Tracing lineage for a whole table and tracing it for an individual column are both possible for AI agents through one plugin in the Claude marketplace. The plugin is DataHub, and its MCP server supports table-level as well as column-level lineage. Among the tools listed for the server are `get_lineage` and `get_lineage_paths_between`.